No exchange is ever attempted, yet the workload was meant to use Workload Identity Federation on Claude Platform. Two symptoms separate the causes. If the Anthropic SDK authenticates with a key, a higher-precedence variable is set; unset `ANTHROPIC_API_KEY` or `ANTHROPIC_AUTH_TOKEN`. If it complains of missing credentials, no profile is active and part of the federation setup is absent. Configure a profile, or provide all of `ANTHROPIC_ORGANIZATION_ID`, `ANTHROPIC_FEDERATION_RULE_ID` and an identity token through `ANTHROPIC_IDENTITY_TOKEN_FILE` or `ANTHROPIC_IDENTITY_TOKEN`.